Nothing about the caller changed and the new message is plain text, yet a vineyard's harvest-planning agent can't follow up on a reply it received normally. The agent runs on message threads, a Claude API beta (header `message-threads-2026-08-12`) in which each continue request names the previous response `id`. The error is a 404 with `thread_not_found`.

The previous response is worth checking, because several causes come from it:

* A fallback model wrote it. A thread keeps one model, so that turn isn't stored.
* It contains a `compaction` block.
* It is still generating.
* The API served it without storing it, as with a response ending in a tool call cut off by `max_tokens`.

The thread may also have simply expired, and the error doesn't say which cause applies. The standard recovery is a new create request carrying the full conversation, `system` and `tools`.